If a helper script is missing after a custom Agent Skill update on the Claude API, look at what the update uploaded. Sending just a revised `SKILL.md` yields a version without the scripts and resources that were left out, since earlier files are not inherited. The remedy is to re-upload the entire bundle and keep its frontmatter `name` the same as the Skill's existing name, which is required. This is the snapshot rule for Skill versions: every new version is complete in itself and never a delta.